The Subtext connector in the Claude marketplace, which provides session replay for AI agents, has six session review tools. They are `review-list-sessions`, `review-open`, `review-summary`, `review-zoom`, `review-snapshot` and `review-close`. Each of these names begins with the prefix `review-`, which sets them apart from the connector's tools that begin with `privacy-`.